**Repeating a header is normal HTTP, so why is my second beta lost?**

*Each middleware in our stack adds its own `anthropic-beta` line. I always understood repeated headers get merged. On Google Cloud, only one of our Claude betas seems active.*

Don't count on merging there. Google Cloud reads a single `anthropic-beta` header and disregards any others, so the names on the extra lines never take effect. Have your middleware collect the names and emit one header with commas between them:

```
anthropic-beta: thinking-binding-controls-2026-08-01,mid-conversation-tool-changes-2026-07-01
```

Use this single-header form whenever you send several Claude betas by header. Check too that the platform accepts each beta you list, since acceptance varies by platform even though names stay the same.